An IT administrator at a furniture retailer maintains an internal catalog of the software her colleagues use. The analytics team wants to link Claude to their Amplitude data, and she needs a quick entry recording how many tools come with it and how they are named.

The Amplitude connector's listing in the Claude marketplace names 24 tools. Each name begins with one of seven prefixes, which gives her a simple way to group them:

- `get_`: 9 tools
- `use_`: 7 tools
- `manage_`: 3 tools
- `search_`: 2 tools
- `query_`, `render_` and `run_`: 1 tool each

Those counts add up to 24. For her catalog she can note sample names exactly as listed, such as `get_amp_taxonomy`, `manage_amp_events`, `search_amp_entities` and `use_amp_flags`.